`/code-review`, Auto-fix, `/autofix-pr`, and Claude Ship are alternatives to Claude Code's `/ship` and `/steward`, the commands that get a pull request ready from your session. `/code-review` gives you a review alone. Auto-fix and `/autofix-pr` make fixes as feedback arrives, working from a cloud session. Claude Ship provides agents for whole repositories and is billed to an organization.